To decide what needs fixing, an engineer at a weather-alerts service ran every sandbox script and wrote down only those that returned errors. The list came out nearly empty.

Errors are the wrong filter. In a `limited` cloud sandbox on Claude Managed Agents (beta), the Claude API accepts many of the affected calls before December 14, 2026, so a call that succeeds may still need to move. The list should be built from two rules instead, whether or not the call works today:

- Every call made with a key owned by another organization, meaning one that neither runs the session nor counts as trusted. A Claude Code routine token from a trusted organization still counts as another organization's.
- Every call that the Claude API documents as failing from `limited` sandboxes with a key from any organization.

The second rule catches calls made with the service's own keys too.